A workflow run, started through the dynamic workflows feature of Claude Managed Agents multiagent sessions (beta), is suited to jobs with a large number of pieces. Typical cases are reviewing hundreds of documents, cross-checking many sources, and repeating the same step across many items. For work of that size, a run does better than a roster, the list of agents a coordinator delegates to.